**What decides whether a JWT from my identity provider can get a Claude Platform token, and whose identity does that token carry?**

A federation rule decides both. In Workload Identity Federation (WIF), a rule (ID prefix `fdrl_...`) ties together two other resources: a federation issuer (`fdis_...`), which registers an OIDC identity provider with your organization, and a service account (`svac_...`), the non-human identity that a federated token acts as. The rule carries match conditions. A JWT that comes from the rule's issuer and satisfies those conditions can mint a token, and the token acts as the rule's target, meaning the service account that the rule names. Rules can be created through the Admin API with an `org:admin` OAuth token.